Grace is writing a typed wrapper around her company's calls to Amazon Bedrock and needs to define a class for what comes back after she sets up a container for agent memories.

When she creates a memory store through the Managed Agents beta of the Claude API on Amazon Bedrock with `POST /anthropic/v1/memory_stores`, the response is a `BetaManagedAgentsBedrockMemoryStore` object. It has eleven fields. `type` is always `"memory_store"`, and `id` is the store's identifier. `name`, `description`, `metadata` and `backend` describe the store. `created_at`, `updated_at` and `archived_at` are date-time strings. `created_by` identifies the caller that created it, and `resource_arn` is the store's ARN. Grace marks `archived_at`, `created_by` and `resource_arn` as nullable in her class, because each of those three can be null.